**Giving a Claude Code subagent more than 32 skills**

Thirty-two is the largest number of skills that a Claude Code subagent preloads, a limit set by version 2.1.295 on October 8, 2026, which also made each skill preload a single time. A subagent that needs more depends on the Skill tool, since having that tool lets it invoke the ones that were left out. The cap governs what is preloaded from the subagent's `skills` field.